An address with a port number, a query string, a fragment, or a user name and password embedded in it can't be used to connect an authorization server to Claude Tag's federated agent access, and neither can one containing spaces or special characters. What works is a complete HTTPS URL, with or without a path, no longer than 256 characters under the current limit, which may change. Any slash at the end is removed, and gateway host rules carry over. These constraints govern the **Token endpoint** value.